A trivia bot for a chat community sometimes logs a result that has an object but no reason inside it, and the developer's monitoring code counts those turns as healthy. The bot uses cache diagnostics on the Claude API, which compares each request with the previous one to explain prompt cache misses.

A `diagnostics` value of `{"cache_miss_reason": null}` says that the comparison was still running at the moment the response was serialized. This can happen when a response starts very quickly. The value shows neither a match nor a change, so the bot should record the turn as inconclusive and look at the next turn's result. In the Python SDK, where `response` is the returned message, the case gets its own branch:

```python
diagnostics = response.diagnostics
if diagnostics is None:
    print("No divergence detected.")
elif diagnostics.cache_miss_reason is None:
    print("Comparison still pending.")
else:
    print(diagnostics.cache_miss_reason.type)
```